# Troubleshooting: Anthropic Terraform provider authentication in CI

These entries cover pipelines that run the Anthropic Terraform provider against the Claude API with Workload Identity Federation, where a job exchanges its identity token for an access token.

**`terraform apply` fails on GitHub Actions.** Check whether the job uses the federation environment variables. The command authenticates once to plan and again to apply, but by default a GitHub Actions identity token is accepted a single time. A federation profile saves the access token for the second connection. Save the job's identity token to a file, write a profile that names your rule, service account, organization and that file, place it at `configs/<name>.json` in the configuration directory, and set `ANTHROPIC_PROFILE` to `<name>`.

**The job acts as the wrong identity, and the log shows no warning.** Look for `ANTHROPIC_API_KEY` or `ANTHROPIC_AUTH_TOKEN` in the job's environment. If the provider block lacks a `profile` argument, either variable silently overrides the profile. Delete the variable from the job.

**The rule covers several workspaces, and you need to pick one.** Put the workspace in the profile file's `workspace_id` setting. This applies both to a rule for all workspaces and to a rule for more than one.

**The workflow manages workspace resources but cannot manage a service account or a federation rule.** Inspect the rule's `oauth_scope`. With `workspace:developer`, the workflow's reach ends at resources inside the workspace. Workspaces, service accounts, federation issuers and federation rules are organization resources, and that scope does not cover them.